**Building verified onboarding data for Wealthbox**

Onboarding information can come from uploaded materials and from connected systems, and those sources may conflict with each other. Advisors working in Wealthbox CRM can have the inputs assembled into a verified onboarding data set, with the conflicts reconciled and the resulting information and work routed to Wealthbox. The Wealthbox plugin for Claude handles this through its `orchestrate-onboarding-data` skill.